Weekly workout plans in a fitness app run to many paragraphs, and members give up while the Claude API response is still arriving. The developer assumes that paying for quicker generation is the only fix.

A task's wall-clock time breaks down approximately as:

```
task time = calls × time to first token + output tokens ÷ output speed + everything else
```

Fast mode is a paid lever on the middle term. That term also shrinks when the response has fewer output tokens, which adds no cost, and thinking tokens count whether or not they are displayed. So shorter plans deserve a trial alongside fast mode.

"Adds no cost" refers to dollars only. A shorter plan can be a worse plan, so neither change is a win until the project's eval (its test of answer quality) shows that quality held and a measurement shows that the wait fell.